A marketing manager at a furniture retailer runs ads on several platforms and is tired of logging into each one separately to adjust campaigns or pull numbers. She already works in Claude and wonders whether she can handle the ads from there.

Windsor.ai for Paid Media is a plugin in the Claude marketplace built for this job. Made by Windsor.ai, it lets a user create, change and report on ad campaigns from Claude, with the work going through Windsor.ai. It covers seven platforms: Google Ads, Meta Ads (Facebook and Instagram), TikTok Ads, LinkedIn Ads, Microsoft Ads (Bing), Amazon Ads and ChatGPT Ads. To start, she opens the plugin's marketplace listing and uses the "Add to Claude" link.